**Cart and return tools in the Commerce Layer Metrics MCP server**

The Commerce Layer Metrics MCP server, available through the Claude marketplace, has four tools for carts and four for returns. They interact with the Commerce Layer Metrics API and cover an organization's cart history and return history.

Cart tools:
- `carts-breakdown`
- `carts-date-breakdown`
- `carts-search`
- `carts-stats`

Return tools:
- `returns-breakdown`
- `returns-date-breakdown`
- `returns-search`
- `returns-stats`